**Messages from other Claude Code agents in the TypeScript Agent SDK**

A Claude Code session can hear from agents inside its own process, namely teammates and subagents, and from your other sessions. Those other sessions, called cross-session peers, may sit on the same computer or, when Remote Control carries the message, on a different machine of yours. On macOS and Linux they need Claude Code v2.1.224 or later, and native Windows follows a separate requirement. Whichever of these agents is the sender, the TypeScript Agent SDK describes it in the message's `origin`, which has `kind: "peer"`.